Meeting prep, follow-up drafts and pipeline review can draw on an advisory firm's portfolio and customer relationship management (CRM) data without stepping outside the permissions and controls the firm already has, according to one company collaborating with Anthropic. It said, "Advisors walk in prepared, without spending hours pulling everything together." The company is Orion, and the tool it described is its plugin for Claude for Financial Advisors.